Scores of 70, 68 and 68 without help, and 59, 63 and 63 with help on offer, came from Claude Opus 5.5 at `low` effort on Chartography, a 100-question chart-reading benchmark that Anthropic ran on Claude Managed Agents. The help went almost entirely unused: over the three runs and 300 tasks, Opus 5.5 asked for it once. The model standing by was Claude Fable 5.1, set up as the advisor, a model that the executor may consult but is not bound to call.